**Do I have to stop Claude from making parallel tool calls before adopting async tools on the Claude API?**

No. When one response contains several tool calls, some can be async, meaning answered right away and finished later. For a slow call to a custom tool, send a running result (`"status": "running"`) first, and answer the other calls in the same message:

```json
{
  "role": "user",
  "content": [
    {
      "type": "tool_result",
      "tool_use_id": "toolu_01",
      "content": "Started job 12. The tests are still running.",
      "status": "running"
    },
    {
      "type": "tool_result",
      "tool_use_id": "toolu_02",
      "content": "README.md has 40 lines."
    }
  ]
}
```

You need a model that supports async tools, your own tool loop, and the wait tool (`wait_20261101`), which lets Claude wait for results, in `tools`. Only custom tools that the request defines qualify, so bash, server tool and MCP connector calls can't be async. Claude can call a risky tool, such as a deploy, while a call runs, so enforce approvals in your own code.